**Summary delivery format in the earnings-analysis skill**

The earnings-analysis skill in Anthropic's anthropics/financial-services repository supplies a template for the summary given with a finished earnings update. It reports the result, three key takeaways, updated estimates, the rating and the price target:

```
[Company] Q[X] [Year] Earnings Update Complete

Results: [BEAT / INLINE / MISS]
- Revenue: $X.XB ([beat/missed] by $XXM or X%)
- EPS: $X.XX ([beat/missed] by $X.XX)

Key Takeaways:
■ [Takeaway 1]
■ [Takeaway 2]
■ [Takeaway 3]

Updated Estimates:
- FY[Year]E Revenue: $XX.XB (prior: $XX.XB, [+/-]X%)
- FY[Year]E EPS: $X.XX (prior: $X.XX, [+/-]X%)

Rating: [MAINTAINED / RAISED / LOWERED] [RATING]
Price Target: $XXX (prior: $XXX) - [+/-]XX% upside
```

A list of deliverables and the file name follow these lines.